A platform lead at a logistics company sends upgrade instructions to every team each quarter and then watches the work drag on. She wonders whether large engineering organizations struggle the same way.

Spotify did. In an Office Hours conversation with Boris Cherny, Niklas Gustavsson, Spotify's Chief Architect and VP of Engineering, described the period before fleet management, Spotify's infrastructure for changing code across its whole code base. A migration, such as moving to the latest Java version, went out to teams as a description or tutorial. Hundreds of teams then performed the same operation manually over thousands of components. Each migration took many months, and Spotify could do maybe ten a year. Gustavsson said the company was barely keeping up with the supported version of its framework, and that migrations topped the list of annoyances in internal surveys.